# How to review a firewall allowlist for a third-party Claude Desktop deployment

These steps are for administrators of third-party (3P) deployments of Claude Desktop who last checked their network rules before late September 2026.

1. **Decide whether to drop two hosts.** Version 2.16120.0 (2026-09-29) removed `a-cdn.anthropic.com` and `a-api.anthropic.com` from the network requirements list, where they stood under nonessential telemetry. The app had not contacted either one since 2.110.0. You may delete both entries, and leaving them in place is harmless.

2. **Account for Linux spellcheck.** Version 2.19675.0 (2026-10-01) added the Linux spellcheck dictionary download to the Egress Requirements list. On Linux, `disableNonessentialServices` also began to skip that download. The setting turns spellcheck off too, so tell Linux users before you apply it.

3. **Check the gateway's authentication scheme.** In v2.9939.2 (2026-09-24), Code and Cowork sessions on a gateway configured with `inferenceGatewayAuthScheme: "x-api-key"` stopped sending nonessential Claude Code traffic to `api.anthropic.com`. That traffic consists of usage telemetry, error reports, and release-note and registry fetches. The effect matches setting `disableNonessentialTelemetry` to `true`.

4. **Record the final address of each managed MCP server.** Also in v2.9939.2, connections to managed MCP servers stopped following HTTP redirects. This covers the entries in `managedMcpServers` and the MCP servers that come from organization plugins. A server whose URL redirects reports a configuration error. Find the address where the redirect ends and enter that address in the configuration.